**Q: Where do my backend API keys go in the Claude Tag gateway sample? And if I bolt on an extra secret header of my own, is there anything to watch for?**

Keep the keys in environment variables. The config of the sample (anthropics/claude-tag-wif-gateway-sample) holds no secrets: it names the environment variables that carry downstream credentials and never contains the values.

For the extra header, watch how you compare it. The sample's code has no manual secret comparison, because all of its claim comparisons happen on signature-verified data through the JWT library. If you add a shared-secret check of your own, the README advises comparing with `hmac.compare_digest`, not `==`.